To let one Google service account obtain Claude API tokens with a 600-second lifetime and the `workspace:developer` scope, describe the Google-signed token that it presents and the Anthropic service account that it maps to. Workload Identity Federation on Claude Platform calls this record a federation rule. The sample below accepts tokens issued for the audience `https://api.anthropic.com` whose numeric ID (`sub`) and address (`email`) both match. Fill in real `fdis_`, `svac_` and `wrkspc_` IDs.

```json
{
  "name": "gcp-inference-worker",
  "issuer_id": "fdis_...",
  "match": {
    "audience": "https://api.anthropic.com",
    "claims": {
      "sub": "104892101234567890123",
      "email": "inference-worker@my-project.iam.gserviceaccount.com"
    }
  },
  "target": {"type": "service_account", "service_account_id": "svac_..."},
  "workspace_id": "wrkspc_...",
  "oauth_scope": "workspace:developer",
  "token_lifetime_seconds": 600
}
```